**A first Skill upload from the terminal**

Noor is a freelance grant writer who is comfortable in a terminal but has no wish to set up a programming project. She has written instructions for drafting funding proposals and wants one command that registers them with Claude.

The Claude API's Create Skill endpoint can be called with curl. A Skill's files must share one top-level directory with SKILL.md at its root. With her key in `ANTHROPIC_API_KEY`, the request looks like this:

```bash
curl https://api.anthropic.com/v1/skills \
    -H 'Content-Type: multipart/form-data' \
    -H 'anthropic-version: 2026-10-21' \
    -H "Authorization: Bearer $ANTHROPIC_API_KEY" \
    -F 'files[]=@/path/to/file'
```

The key goes in an `Authorization: Bearer` header, and `-F` attaches a file to `files[]`. The example 200 response for this command is a Skill object whose `source.type` is `"custom"`, the value for a Skill authored by the platform user and private to their workspace.